The Antitrust Policy of the Model Context Protocol (MCP) project includes a short rule on participation. Technical participation in the project shall be open to all. The policy attaches a single condition to that openness, which is compliance with the provisions of the project's charter and its other governance documents.